Mei writes a small script that turns Claude organization setting changes into readable chat messages for her team. One message came out as "changed from off to off", for the option that lets members reach the API by logging in to an app with no key. Her code had treated null as false.

The data comes from the Claude API's `GET /v1/compliance/activities`, where a `ClaudeOrganizationSettingsUpdated` activity lists changed settings in `updates`. The `type` `keyless_sign_in_enabled` covers the setting that allows members to use the API without an API key, by signing in to an app.

```json
{
  "type": "keyless_sign_in_enabled",
  "current_value": false,
  "previous_value": null
}
```

For this type, a null `previous_value` means the setting had not been set for the organization, so it was on. The correct message is "changed from on to off".